The `config` object is one of four objects in the JSON body of the Zoom plugin's Scribe batch submit example, next to `input`, `output` and `notifications`. It has three settings for the Zoom Scribe job. `language` is the string `en-US`, while `word_time_offsets` and `channel_separation` are both the boolean `true`.

```json
"config": {
  "language": "en-US",
  "word_time_offsets": true,
  "channel_separation": true
}
```